**Run directly on this Mac, remote control, and the sandbox**

**Run directly on this Mac** and remote control are two ways of running Claude Science (beta) code in which the code runs inside a sandbox, a restricted environment. To help protect your Mac, the sandbox blocks some file names that Mac apps use. As a side effect, a repository clone, a package install, or a workflow can fail with this error:

```
Operation not permitted
```

`git clone`, `pip`, and Snakemake are tools that can hit the block, and each has its own fix.